A data-cleaning agent works through a spreadsheet import in phases: inspect, repair, verify. Its Claude model does not run the preserved-thinking check, the comparison that invalidates later thinking blocks when earlier turns are rewritten. The developer's code shortens one more old tool result before every request, and the prompt cache misses turn after turn.

On Claude API models without that check, client-side pruning works: the client collapses bulky tool results to one-line extracts. The trouble here is timing, since altering history on every request produces a new cache miss each time.

The developer should prune at natural boundaries, such as when the inspect phase completes, and keep the existing message array byte-identical until the next prune. Each prune then costs one cold cache miss. Before switching models, check Anthropic's Preserved thinking page, because this pattern breaks thinking blocks on models that run the check.